Turning on the browser member `javascript_exec` and placing a cache breakpoint on the toolset looks like this in a Claude Messages API request:

```json
{"type": "browser_toolset_20260801", "configs": {"javascript_exec": {"enabled": true}}, "cache_control": {"type": "ephemeral"}}
```

The member setting sits under `configs`, and the breakpoint sits at the entry level, the only place where a computer or browser client toolset takes `cache_control`. Both fields can be left out. A third optional field, `allowed_callers`, has a single permitted value, `["direct"]`.